Consistency across future contract reviews is the reason an attorney's ruling on a new kind of term can be written into `~/.claude/plugins/config/claude-for-legal/commercial-legal/CLAUDE.md`, the team's practice profile. When the playbook is silent on a term, Claude asks the reviewing attorney whether that class of issue should be escalated and offers to save the reply there, instead of guessing at a threshold. Anthropic specifies this in the escalation-flagger skill of the claude-for-legal commercial-legal plugin.